**`research-desk/solutions` in anthropics/cwc-workshops**

`research-desk/solutions` is a folder in Anthropic's GitHub repository anthropics/cwc-workshops. It belongs to The Research Desk, a hands-on Claude Managed Agents workshop for building an equity research desk that reads SEC filings. The workshop leaves parts of its app unfinished as numbered `TODO(workshop-N)` stubs, and this folder holds the finished versions of those files. Each one sits at the same path it has in the app:

```
src/lib/orchestrator.ts
src/app/api/desk/stream/route.ts
src/lib/provision.ts
src/lib/analysis.ts
src/lib/sessions.ts
```